**The "set a reminder" tool**

"Set a reminder" is the last of the three custom tools in the reminder project of the Claude Academy course "Claude with Google Cloud's Vertex AI". It gives Claude a way to actually create reminders, providing the mechanism for setting up future notifications that Claude otherwise lacks. It works alongside two other tools, one that gets the current date and time and one that adds a duration to a date and time.